The maker of a crossword-clue generator wrote a little helper that looks at each outgoing Claude request and labels it "staging" or "production" according to the key it carries. Since the Anthropic SDK was upgraded to the release for API version `2026-10-21`, every request gets the label "unknown".

The helper is looking in a header that no longer holds the key. The upgraded SDK sends the API key as `Authorization: Bearer <key>`, where earlier releases used `X-Api-Key: <key>`. Calls to Claude still succeed, because the Claude API accepts a key in either header, but code inside the program that reads `X-Api-Key` has to change.

Search the codebase for that header name in three kinds of places: middleware such as this helper, log filters, and test stubs. Update each one to read `Authorization`, where the value is the word `Bearer` followed by the key.